Each fictional world in a fantasy wiki builder gets one conversation, whose ID the app stores and reuses. After the developer upgrades the agent so it can launch background jobs, newly created worlds get the ability, while older worlds behave exactly as before.

This is expected in Claude Managed Agents (beta). Updating an agent from the `coordinator` type to `multiagent_20261001` replaces the agent's `multiagent` block, the configuration for its subagents, workflow runs and advisor. Sessions that already exist aren't changed by that update. The older worlds are still running sessions created before the move, so their agent can't start workflow runs or define subagents itself.

Only a session created after the update uses the new block. To give an older world the new abilities, the app creates a fresh session with the agent, stores that session's ID in place of the old one, and sends the work in a `user.message`.